**Q: I'd like Claude Code to stop launching shell commands in the background, without banning Bash. Can a rule look at how a tool is being called?**

Yes. Write a deny or ask rule as `Tool(param:value)` to match on one input parameter. A deny rule blocks the call, and an ask rule shows a permission prompt for it.

```json
{
  "permissions": {
    "deny": ["Bash(run_in_background:true)"]
  }
}
```

That rule matches Bash calls that run in the background. Likewise, `Agent(model:opus)` matches Agent calls requesting the Opus model tier, and `Agent(isolation:worktree)` matches Agent calls requesting a git worktree.

This form is for deny and ask rules. Allowing one parameter value wouldn't establish that the call is safe overall, so allow rules continue to use each tool's specifier syntax, such as `Bash(npm run build)`.